An AWS organization policy could be shutting Anthropic out if one of your IAM roles rejects a request carrying both your external ID and a source identity that role accepts. Rejections of requests with either value absent or incorrect are normal for an Amazon S3 customer-owned storage bucket under Enterprise Frontier Safeguards, in beta, because the roles are required to turn those away. Requests of that kind are sent by Anthropic's daily check of the bucket and by **Test setup**.